`/goal` in Claude Code received two changes in version 2.1.239. Its repeat check-ins on long-running background work now back off: the first interval is 30 minutes, the next is 1 hour, and after that they come every 2 hours. Previously they repeated every 30 minutes. In addition, resuming a session from the `claude --resume` picker now restores that session's active goal.